Shops running SolidWorks, Creo, NX or Inventor have no path to one skill in Claude for Manufacturing, since the Anthropic plugin's README says no MCP (Model Context Protocol connection) exists for those CAD systems. They can still use `trade-study-report`, whose input is a variant manifest that can be completed by hand. What they lose is CAD variant generation, which has no fallback and requires a live link to desktop Autodesk Fusion or to a CAD system attached via `custom-connector`. The skill that depends on that link is `design-space-explore`.